A flagged request in Claude Code used to end in a refusal when the configuration left just an older Opus model available, or no Opus model at all. The October 30, 2026 release, version 2.1.314, replaced that outcome with a retry on a different model. The three configuration names that can produce this restricted situation are `deniedModels`, `availableModels` and `ANTHROPIC_DEFAULT_OPUS_MODEL`.